An open-source maintainer is signed in to the GitHub CLI, `gh`, yet git fails with `terminal prompts disabled` while Claude works on his GitHub pull request in Claude Code. Git needed a sign-in and couldn't ask during the watch, which is Claude's continuing work on a pull request after `/ship` or `/steward`.

From a second terminal in the checkout, he runs:

```bash
gh auth setup-git
```

This sets git up to use his `gh` sign-in. The change covers all his repositories on GitHub, including ones beyond this checkout.

Running the command also ends the watch. To bring it back, he types `/steward` at the Claude Code prompt, and he repeats any `+botname` or base branch that he named when he started it.